Halfway through setup, a general counsel paused to take a call, and she returns days later wondering whether she must start over. The `cold-start-interview` skill in the litigation-legal plugin (anthropics/claude-for-legal) begins with a cold-start check that reads the practice profile CLAUDE.md. If the file contains this marker, Claude greets her and offers to resume from that section:

```
<!-- SETUP PAUSED AT: -->
```

The check handles three other states. With no file, the interview starts. With `[PLACEHOLDER]` markers but no pause comment, the template was never completed, so Claude offers to start fresh or resume where the placeholders begin. A fully populated file, with no placeholders and no pause comment, counts as already configured and is not overwritten without `--redo` or asking the user.